Ambral's core research engine, as described by Anthropic in November 2025, was built by CTO Jack Stettner with the Claude Agent SDK. It is organized around Claude sub-agents, one per data type; in Stettner's words, "for every type of data we have a dedicated sub-agent which is an expert in understanding that data." The sub-agents retrieve and reason across usage data, Slack messages, meeting transcripts and product interactions. They back both ways the AI account-management product is used: users chatting with the system, and automations that Ambral builds for customers.